**No new Safety Cases in our bucket since a permissions change, yet API calls still succeed. Is that expected? We're on Claude Platform on AWS with EFS.**

It fits how Enterprise Frontier Safeguards (EFS, in beta) handles a failure of the storage for Transcripts and Safety Correspondence. For as long as Anthropic can't write to that bucket, you don't receive Transcripts (readable copies of prompts and responses) or Safety Cases there. On Claude Platform and Claude Platform on AWS, a failure of this storage alone doesn't block requests.

Note the word "alone." If writes of Sealed Safety Data are failing as well, requests keep working only during a grace period of up to 24 hours, and Anthropic might refuse them afterward.